For a quick check of a new Terraform module, a freelance DevOps consultant wants only a handful of credentials from a client's vault rather than the whole list. The `anthropic_beta_vault_credentials` data source, which lists a vault's credentials in the Anthropic Terraform provider (public beta), has an optional Number argument for this, `max_items`. It sets the maximum number of items to fetch. When `max_items` is unset, all items are fetched. A value of 0 does the same thing: it fetches all items, not none. To cap his check at five credentials, he sets the argument to 5, and he removes the line later when he wants the full list.

```hcl
variable "vault_id" {
  type = string
}

data "anthropic_beta_vault_credentials" "sample" {
  vault_id  = var.vault_id
  max_items = 5
}
```